**Placeholder or nothing at all**

Code running in an agent's sandbox meets a stored secret in one of two ways: it sees a placeholder, or the secret never comes into the sandbox. The placeholder case is bounded by three things, namely the hosts the credential allows, its injection location, and the hosts the environment allows. The other case is bounded by the URL of the MCP server the credential is for. In a Claude Managed Agents (beta) vault, the former is an environment variable credential and the latter is an MCP credential.